**Q: Once the container for Anthropic's computer use demo is up, what will I see? Just terminal logs?**

You get a visual interface with two sides. Anthropic's computer use reference implementation, titled the Claude Computer Use Demo, shows a chat interface on the left where you talk to Claude. On the right is a browser environment, Firefox running in the Docker container, where Claude interacts with web pages and applications. Those interactions come from computer use: Claude sends tool use requests, and the implementation's code turns them into actions such as keypresses and mouse movements. The chat panel also carries a warning never to give access to sensitive accounts or data.